**Which status code should my client expect from plugin reads when the Compliance API is disabled?**

That depends on the key. For `GET` requests to the Claude Enterprise Plugins API with the Compliance API off:

- A key that has `read:compliance_org_data` but neither `read:plugins` nor `read:org_audit` gets `400`.
- A key with no organization of its own gets `404` instead, on every request.

The first case arises because `read:compliance_org_data` grants the plugin `GET` endpoints only while the Compliance API is on. The `400` rule does not apply once the key also carries `read:plugins` or `read:org_audit`. Handle both codes in your client, and keep in mind that in this state a `400` need not mean a malformed request and a `404` need not mean a missing plugin.